**How long is "Building your first workflow with Cowork", and should I prep anything?**

Anthropic's "Building your first workflow with Cowork" webinar runs 45 minutes. Its format is a live build-along, in which Anthropic's Customer Success Team walks attendees through building a personal weekly digest from scratch, followed by Q&A. On preparation, Anthropic gives one piece of advice: "This session will be most valuable if you come with connectors ready to connect!" Having connectors ready before the session starts is therefore the step that Anthropic recommends. The stated aim is for attendees to walk away with practical next steps for using Claude as part of their daily workflow.